Running the sandbox on infrastructure you control means giving up one way of keeping secrets from sandbox code in Claude Managed Agents (beta). That mechanism stores the secret in a vault, shows the code only a placeholder, and substitutes the true value into outgoing HTTPS requests to permitted hosts. Its name is the environment variable credential, and a self-hosted sandbox cannot use it.